# Model-by-model lookup for the fallback credit beta

Start from the model you call and read across. Fallback credit is a Messages API feature: a refusal returns a token, and a retry on another model that sends it avoids paying to cache the conversation twice. Every "Beta" below marks a listed pairing of model and platform.

The first column stands for four platforms with identical coverage: the Claude API, Claude Models on Google Cloud (Anthropic managed), Claude Models on Google Cloud (Google managed), and Microsoft Foundry (hosted on Anthropic).

| Model | Those four platforms | Amazon Bedrock | Amazon Bedrock (bedrock-runtime) | Claude Platform on AWS |
| --- | --- | --- | --- | --- |
| Claude Fable 5.2 | Beta | Not listed | Beta | Beta |
| Claude Mythos 5.2 | Beta | Not listed | Not listed | Not listed |
| Claude Fable 5.1 | Beta | Beta | Not listed | Beta |
| Claude Mythos 5.1 | Beta | Beta | Not listed | Not listed |
| Claude Fable 5 | Beta | Beta | Not listed | Beta |
| Claude Opus 5.6 | Beta | Not listed | Beta | Beta |
| Claude Opus 5.5 | Beta | Beta | Not listed | Beta |
| Claude Opus 5 | Beta | Beta | Not listed | Beta |
| Claude Sonnet 5.6 | Beta | Not listed | Beta | Beta |
| Claude Sonnet 5.5 | Beta | Beta | Not listed | Beta |

Three patterns stand out. The two Bedrock columns never overlap: six models sit under Amazon Bedrock and three under bedrock-runtime. Claude Platform on AWS covers eight models and includes no Claude Mythos model. Claude Mythos 5.2 appears in none of the three AWS columns. Microsoft Foundry hosted on Azure has its own shorter list: Claude Opus 5.5, Claude Opus 5, Claude Sonnet 5.6 and Claude Sonnet 5.5.